A gardening app receives two kinds of message. One user asks, "What treatments are growers recommending for box blight lately?" Another pastes a nursery's product link and writes, "Will this shrub tolerate shade?" The developer wonders whether both count as the same web feature in the Claude API.

Claude Platform separates them into two server tools, both run by Anthropic. The open question suits the web search tool, which searches the web and cites results; its basic version is `web_search_20250305`. The pasted link suits the web fetch tool, which reads content from specific URLs and adds it to Claude's context; its basic version is `web_fetch_20250910`. The deciding question is whether the address is already known.

Their domain filters differ as well. In `allowed_domains` or `blocked_domains`, web search supports subpaths, so `example.com/blog` matches `example.com/blog/post-1`. Web fetch matches on the domain alone, and an entry with a path never matches one of its URLs.